An IT engineer at a logistics firm, Darnell, is writing a background service that works with Zoom Phone for the whole company account instead of for one signed-in employee. He wonders whether his configuration needs something that identifies the account.

The variable for this case is `ZOOM_ACCOUNT_ID`. The Zoom plugin for Claude lists it in its Zoom Phone environment variable reference as optional, and ties it to S2S patterns, where S2S stands for server-to-server. Its stated use is account-level service integrations, which matches what Darnell is building.

He finds the value in Zoom Marketplace, in the credentials of the Server-to-Server OAuth app, and adds it to `.env`:

```
ZOOM_ACCOUNT_ID=
```

A colleague who builds a user OAuth app can leave this key out, since it is optional and applies to S2S patterns. That colleague needs `ZOOM_REDIRECT_URI` instead, which the reference requires for user OAuth.